**Files or code: where to define Managed Agents agents and environments**

A team setting up Claude Managed Agents can describe its agents and environments in files under version control, or it can create them from application code. Files are the recommended route. In-code creation, for example with the Ruby SDK's `client.beta.environments.create` or `client.beta.agents.create`, is reserved for situations that require programmatic provisioning. With the file-based route, the step that syncs the definitions is the `ant` CLI command `ant apply`.